Suppose a verification script is deployed right after Access Transparency is enabled for an organization, and each request that it sends to the log endpoints of Anthropic's Compliance API comes back `404`. If no Access Transparency event has been recorded since enablement, those responses are what the platform is designed to send. The arrival of the first event is what brings the organization's transparency log, the beta append-only record of those events, into existence.